Sofia's startup script loops over her Claude tool catalog, turns each description into numbers one at a time, then rescales every result by hand. The Claude Cookbook's Python recipe "Tool search with embeddings" shows a shorter route: build all the text first, then embed the whole list in one batch.

```python
tool_texts = [tool_to_text(tool) for tool in TOOL_LIBRARY]
tool_embeddings = embedding_model.encode(tool_texts, convert_to_numpy=True)
```

`TOOL_LIBRARY` is the list of tool definitions, and `tool_to_text` is the recipe's helper that writes a tool's name, description and parameters as readable lines. `embedding_model` is `SentenceTransformer("sentence-transformers/all-MiniLM-L6-v2")`, which converts text into embeddings, vectors that capture meaning. With `convert_to_numpy=True`, the output is a NumPy array. Sofia can also drop her rescaling code, because this model returns normalized embeddings by default. That property later lets the recipe compute cosine similarity with a plain `np.dot`.